A JSON body whose `type` is `"telemetry_destination"` describes an OpenTelemetry destination in the Claude API. Alongside `type`, the example body has the strings `id`, `display_name`, and `endpoint_url`, the timestamps `created_at` and `updated_at`, the array `header_names`, and the nested objects `delivery_health`, `state`, `traces`, and `workspaces`. This is the shape shown for a 200 response from Retrieve a Telemetry Destination, which reads a destination by its ID.